Mei builds mobile apps and has only ever talked to Claude through a chat window. She now wants her recipe app to call Claude from code, keep a back-and-forth going with the cook, and show the reply as it arrives.

Her starting point is the first module of the Claude Academy course "Building with the Claude API", which is named "Accessing Claude with the API". Its lessons are Accessing the API, Getting an API key, Making a request, Multi-Turn conversations, System prompts, Temperature, Response streaming and Structured data. The key and request lessons match her first step, while Multi-Turn conversations and Response streaming match the two behaviors that she wants in the app. The module ends with the "Quiz on accessing Claude with the API". The course is at academy.claude.com.